Sub-second query performance at any scale, for AI applications and for real-time analytics, is the claim that one Claude Marketplace listing makes for a fully managed database. The product is ClickHouse Cloud. The marketplace files it as an "Analytical Database" and marks it "Powered by Claude". The performance figure comes from the product's own listing.